A "down-left" re-probe is a single extra test run after the prompt climb in a cost-reduction search for a Claude app. It covers exactly one cell, meaning one model-and-effort pairing: either one effort notch lower, or one model tier lower at the effort that just passed. The search is not reopened. When the cell passes at a cost below the incumbent's (the currently chosen configuration), it becomes the configuration that the final confirm tests. Otherwise the incumbent stands.